"Customer-managed key" refers to where an encryption key lives: in the organization's own key management service. The organization uses that key to encrypt its Claude data. It can be paired with Enterprise Frontier Safeguards (EFS), the beta Zero Data Retention offering that writes to a bucket the organization owns, and there the organization's own key is the recommended choice over an Anthropic-managed key. It can also be paired with Anthropic-managed storage, where on Claude Platform it is one of the two Enterprise Data Controls options.